An engineer at a fitness studio is planning a live-class page in the browser. Before writing code, he asks which notifications his app has to react to so that the video tiles match what participants are actually doing.

The Zoom Video SDK for Web is event-driven: the app listens for events and attaches or detaches video in response. The Video SDK Web reference in the partner-built Zoom plugin (anthropics/knowledge-work-plugins) says an app must listen to four events to render participant videos properly. `peer-video-state-change` reports that another participant's video state changed. `user-added` and `user-removed` report joins and departures. `user-updated` reports state updates such as mute or video.

Each is registered on the client with `client.on`, for example:

```javascript
client.on('user-updated', (payload) => {
  const users = client.getAllUser();
});
```

The other three follow the same shape, with their own event names and handlers.